Sending messages and counting tokens are the only things an attested iOS or macOS app can do on the Claude API with the credential its device receives. That credential lasts 1 hour and is confined to the workspace of the developer who registered the app. Any other API operation falls outside what it authorizes. These are the properties of tokens issued through App Attest, which apps use by way of the Claude for Foundation Models Swift package (beta).